A freelancer, Henrik, moves between a PHP shop, a Flutter app and an Elixir service, and he also needs a few Ubuntu packages. He assumes Claude Code cloud sessions only support downloads for the biggest languages.

The default allowlist is broader than that. In a cloud environment on **Limited** network access with **Allow package managers** checked, the setup of a new environment, sessions can reach packagist.org for PHP Composer, pub.dev for Dart and Flutter, and hex.pm for Elixir and Erlang. The list also has nuget.org for .NET NuGet, cpan.org and metacpan.org for Perl, cocoapods.org for iOS and macOS, hackage.haskell.org and swift.org. Linux distribution entries include `*.ubuntu.com`, launchpad.net and `*.nixos.org`.

Henrik just needs those two settings in place. An organization with the unified HIPAA configuration applied should consult that configuration's network rules.